A user of Kenji's sales assistant asks it to "change a customer's details", and the tool lookup finds nothing because the tool's description says "update" and "record". Kenji built that lookup on word matching and is now adding synonyms by hand.

His lookup is the `search_tools` meta-tool of Model Context Protocol (MCP) progressive discovery, where the model searches for tools instead of receiving every definition upfront. The search strategy behind it is the host developer's choice. A keyword-based strategy, using BM25 or regex matching, is simple and effective, particularly when tool names and descriptions are descriptive, as with `salesforce_updateRecord`. An embedding-based strategy performs vector-similarity retrieval over tool descriptions and handles synonyms and semantic matching better. Kenji's misses come from differences in wording, so embeddings suit his case. Where names already describe their tools well, keywords remain a sound option.